**Q: Keyword or semantic search: which does the enterprise-search `search` skill use for chat and knowledge bases?**

Both, chosen by the kind of question. The `search` skill in Anthropic's enterprise-search plugin tells Claude to use keyword search when it needs exact matches, and that rule applies to chat and knowledge base sources alike. Semantic search, which matches on meaning instead of exact words, covers the other cases, and the skill words it a little differently for each. In chat, Claude is to use natural-language queries for semantic search when appropriate. In a knowledge base, it is to use semantic search for conceptual questions. An exact term calls for keywords in either tool.